**`unknown`: let the attribution lines identify it**

`unknown`, when paired with kind `blocks_removed` or `blocks_replaced`, is the preserved thinking pattern for a history shortening that the Claude API does not name more specifically, or for several edits made at once. The attribution lines from `prefix_diff.py`, the script that compares a pair of requests, supply the missing detail:

```
messages[i..j] removed
replaced by 1 message(s)
```

From there, apply the fix for truncation or for compaction, such as simple compaction (a summary plus the new turn, nothing older).